Verification Portal applicants arriving from a vendor's link, to ask Anthropic for zero data retention or Enterprise Frontier Safeguards (beta), collect input from three technical groups. Cloud admins provide the IDs of the company's other Claude organizations, AWS accounts, Google Cloud projects (as project numbers) and Azure subscriptions that use Claude. Product states whether people outside the company use a product it built on Claude and whether they can prompt the model, and gives a link with a short description. Security names a contact who is reachable 24/7 and on the company's email domain.